**Two things to set up around flagged message content**

Access to the prompts and responses of flagged messages on Claude Models on Google Cloud (Anthropic managed) involves a role and a log setting. For the role, Claude Admin (`roles/claude.admin`) is the single predefined option, and the access it gives reaches all workspaces in the organization. For an audit trail, Data Access logs need enabling, since Google Cloud records these reads there and the logs are off by default. The read itself is `GET /v1/compliance/review/items/{id}` in the Safety Cases API, guarded by `complianceReviewItems.get`.